"AI Fluency for nonprofits" on Claude Academy covers four subject areas: research, writing, data analysis and organization-wide AI adoption. It treats these subjects with the aim of staying true to the nonprofit's mission and values. The scope therefore includes both kinds of day-to-day work, such as analyzing data, and the adoption of AI across the whole organization.